**Troubleshooting: a Claude button on a site with a Content Security Policy**

This entry covers the sign-in and Linked billing buttons of Claude Platform OAuth (beta) on sites that set a Content Security Policy, or CSP.

**The button shows up without its styling.** The button's CSS is supplied as a `<style>` block intended for the page's `<head>`. Check whether your CSP permits inline styles. If it doesn't, copy the rules out of the block and into your site's style sheet.

**Your route only accepts a form submission.** An `<a>` element isn't the right control when the back end needs something like a `POST`. Use a submit button in a form whose action is your route. It contains the same logo and words and picks up the same styles. The comment below marks where the inline logo goes.

```html
<form action="/auth/claude" method="post">
  <button type="submit" class="claude-button">
    <!-- the same inline SVG logo -->
    Sign in with Claude
  </button>
</form>
```

**You switched to a form and your CSP has `form-action`.** Your route redirects to `https://auth.claude.com`, so that origin has to be added to the `form-action` directive.

**Keyboard focus looks wrong after you moved the CSS.** Confirm that this rule was copied too:

```css
.claude-button:focus-visible {
  outline: 2px solid var(--claude-button-text);
  outline-offset: 2px;
  box-shadow: 0 0 0 2px var(--claude-button-fill);
}
```

It draws a 2-pixel outline in the text color, set 2 pixels away from the button, plus a 2-pixel ring in the fill color around the button.